**I keep mixing up agents, environments and sessions in Claude Managed Agents. Given a session, how do I tell what it's running and what it has attached?**

A session is a running agent instance inside an environment. The agent is the persisted, versioned configuration (model, system prompt, tools), and the environment is the template for provisioning the container. Three fields of the session object tie these together:

- `environment_id` is a string naming the environment.
- `agent` is an object holding the agent configuration.
- `resources` is an array of the attached files, repos and memory stores.

To see them, fetch the session with the `ant` CLI:

```sh
ant beta:sessions retrieve --session-id "$SID"
```